**Guarding sensitive data that an MCP server exposes**

When some of the data an MCP server shares as resources (URI-identified context for language models) is sensitive, the server is advised to put access controls on it. A second piece of advice concerns timing: verify a resource's permissions first, then carry out the operation. The 2026-07-28 Model Context Protocol specification words both with the keyword SHOULD, so they rank as recommended security considerations for resources, one level below its MUST requirements.